When a request fails for lack of authorization, Dmitri's Model Context Protocol (MCP) server pastes a sign-in link into the error text and hopes that client apps will pick it out.

A structured place for the link exists. In SEP-1036, the MCP proposal created 2025-07-22, `URLElicitationRequiredError` signals that a URL mode elicitation (a step the user completes on an external page) is needed, and it lists the elicitations in an `error.data.elicitations` array:

```json
{
  "jsonrpc": "2.0",
  "id": 2,
  "error": {
    "code": -32042,
    "message": "This request requires more information.",
    "data": {
      "elicitations": [
        {
          "mode": "url",
          "elicitationId": "550e8400-e29b-41d4-a716-446655440000",
          "url": "https://oauth.example.com/authorize?client_id=abc123&response_type=code&...",
          "message": "Authorization is required to access your Example Co files."
        }
      ]
    }
  }
}
```

Every entry MUST be URL mode and MUST include an `elicitationId`, so Dmitri cannot place a form mode request there. SEP-1036 is a historical record, and the current MCP specification is authoritative.